**Our repo has a thorough system prompt, tool descriptions, docs and tests. Isn't that a richer basis for eval inputs than messy user data?**

*Everything our Claude app is supposed to do is written down there, so I figured cases generated from it would give the best coverage.*

Synthesizing from the codebase is the lowest-fidelity source for eval inputs and the last resort, after production logs, bug reports and hand-written examples. Cases generated with nothing real to anchor them come out simplistic, and steering them afterwards costs more than writing cases would have. If synthesis is all you have, first collect three to five real examples plus a sentence on what makes a case hard, and tell whoever relies on the eval that its inputs are synthetic.